**So one IAM role both writes and deletes transcripts in my customer's bucket. Does every session of that role get both powers at once?**

No. In the Amazon S3 Terraform setup file for Claude Platform's Enterprise Frontier Safeguards (EFS), each S3 statement of the transcripts role is conditioned on `aws:SourceIdentity`, the purpose label that Anthropic's caller sets when it assumes the role. Three labels exist:

- `anthropic-efs-transcripts` may `s3:PutObject` under `transcripts/*`.
- `anthropic-efs-transcripts-removal` may list versions and permanently delete them (`s3:DeleteObjectVersion`) under `transcripts/*`.
- `anthropic-efs-transcripts-check` may write, list and remove a probe object, confined to `transcripts/test-setup/*`.

A session labeled for writing therefore matches none of the delete statements. None of the three can download a transcript either, because the policy never allows `s3:GetObject`.